**Finding out who performed an action in a Claude for Government audit event**

Who did it depends on whether the action came from inside your organization or from Anthropic. For your own people, each event in the Claude for Government Compliance API gives both an ID and an email address, even when the action was only signing in. For Anthropic staff or automated systems, no individual is named, and that omission is deliberate rather than a gap in the data. The first case is read from `actor.user_id` and `actor.email_address`; the second shows up with the actor type `anthropic_actor`.